No paid subscription is needed to read Claude's help documentation or to chat with the AI support bot Fin. Help with deleting an account is also available without paying, though only where the self-serve route is unavailable. This is the support offered to free Claude users, who open the support messenger from Claude.ai once logged in: initials or name at lower left, then "Help," then "Get help."